New TypeScript Agent SDK code should configure thinking through the `thinking` option. Older code may instead adjust the thinking token maximum with a method call on the `Query` object that `query()` returns. To cancel such adjustments and go back to the session's starting `thinking` or `maxThinkingTokens` option, that code passes `null`. The method in question, now deprecated in favor of `thinking`, is `setMaxThinkingTokens()`.

```typescript
// q is the Query object returned by query()
await q.setMaxThinkingTokens(null); // deprecated method
```